**Native Windows, WSL 2 and WSL 1 for Claude Code**

Claude Code can run on Windows natively or inside WSL (Windows Subsystem for Linux), giving three options. Native Windows suits Windows-native projects and tools; it has no prerequisite, and Git for Windows is optional. WSL 2, which must be enabled, suits Linux toolchains or sandboxed command execution. WSL 1, which must likewise be enabled, is the choice if WSL 2 is unavailable. Of the three, only WSL 2 supports sandboxing.